**Can I replace a custom tool result in Managed Agents by sending a corrected one?**

*No async tools here. I answered right after `agent.custom_tool_use`, then saw a `requires_action` idle event for that call and figured it was a second chance.*

It isn't. In Claude Managed Agents (beta), the server accepts another `user.custom_tool_result` for the same call, but that second result has no effect.

The idle event you saw is normal. Sending an allowed call's result as soon as the call event arrives is supported, and in a session without async tools it doesn't stop the session from emitting `session.status_idle` with a `requires_action` stop reason for that call. Your client can ignore the event, since the call already has its answer.